**Flashcards: administering Microsoft Entra federation for AKS in the Claude Console**

These cards cover the Anthropic side of letting Azure Kubernetes Service (AKS) pods on Entra Workload Identity call the Claude API. A federation issuer is Anthropic's record of a trusted Entra tenant, and a federation rule decides which tokens can be exchanged.

**Where does setup begin?**
On `platform.claude.com/keys/workload-identity`, click **Connect workload** and pick the **Microsoft Entra** tile. The wizard covers the issuer, a service account, and a federation rule.

**Which wizard default must a v2.0 setup change?**
The **Token issuer** selector. It is preset to v1 for tenants whose existing registrations emit v1.0 tokens, so choose **v2.0 (login.microsoftonline.com)**.

**How many issuers do three federated tenants need?**
Three, one each. For v2.0 tokens, each has `"issuer_url": "https://login.microsoftonline.com/<TENANT_ID>/v2.0"`.

**Why `"jwks": {"type": "discovery"}`?**
Entra publishes an OIDC discovery document at the tenant's issuer URL.

**Do Admin API requests need other values?**
No, they carry what the wizard takes.

**Is the wizard's `max_jwt_lifetime_seconds` of `7500` sufficient?**
It is for default `client_credentials` tokens, which last 60 to 90 minutes. A tenant token-lifetime policy or Continuous Access Evaluation (CAE) can push tokens beyond it.

**How is that tested?**
Decode the Entra token and compute `exp` minus `iat`. If the answer exceeds 7,500 seconds, raise the setting on the **Issuers** tab. Until then, exchanges fail with an opaque `401` `authentication_error` reading `Authentication failed`.

**What does raising it cost?**
A leaked Entra token remains exchangeable for longer.

**A token has leaked. What now?**
Disable the federation rule. A tight match on `oid`, the managed identity's object ID, limits which identities can exchange tokens.